A DevOps engineer moved a support agent onto short-lived containers. A customer's second message often lands on a different container than the first, and the agent has no record of the earlier exchange.

The Claude Agent SDK solves this with a session store adapter. He passes a `session_store` / `sessionStore` adapter, and the SDK mirrors transcripts to his own backend. Another host can then resume the session from there, which is what stateless containers and serverless hosts require.

The adapter adds a second copy and does not replace the local one. The Claude Code subprocess that the SDK runs still writes the transcript to local disk first, so his container design has to account for that local write as well as the mirrored copy.